The browser comes back to a developer's server after the user approves the app's request, and the app then gets a signed ID token. Two things happen earlier. The user selects Claude from a connector or a login page and signs in to Claude, and then Claude's approval page names the app and shows what it is asking for. These four steps make up signing in with Claude, currently a beta feature.